Aisha runs a cluster for a game studio and needs to swap in a new token where an old one already lives. The value feeds Claude Code's self-hosted Agent Proxy, which reads it from a Kubernetes Secret for a secret reference (an id saved on claude.ai in place of the credential).

To rotate it, she reuses the original `kubectl create secret generic` command, adds `--dry-run=client -o yaml`, and pipes the output to `kubectl replace -f -` with the same context and namespace. The flags and the pipe go before `; unset TOKEN`:

```bash
read -rs TOKEN && [ -n "$TOKEN" ] && printf 'Bearer %s' "$TOKEN" | kubectl --context '<context>' -n '<namespace>' create secret generic example-api-token --from-file=example-api-token=/dev/stdin --dry-run=client -o yaml | kubectl --context '<context>' -n '<namespace>' replace -f -; unset TOKEN
```

She runs it in her own Bash terminal, pastes the token when the command waits, and tests before revoking the old token.